Who decides the timing, the transcripts and the handling of those transcripts when an agent's memory is curated? With a self-built dream for Claude Managed Agents, the developer decides all three and also selects the prompts and models. This gives more control than built-in Dreams, which are in research preview on the Claude API. A worked example is the Claude Cookbook recipe "Dreaming with a dynamic workflow".